Want to adjust the lifecycle rules on your customer-owned Amazon S3 bucket in the Enterprise Frontier Safeguards (EFS) beta? Avoid writing a rule of your own that archives or expires objects, and don't enable S3 Object Lock. Either change causes the bucket to fail two checks: **Test setup** and the check that Anthropic runs each day. Make lifecycle changes solely by setting `ReviewExpiryDays`.